A quantitative analyst is moving a grid of share prices from a spreadsheet into Python and is unsure which assumption runs down and which runs across. Task 4 (Chart Generation) of the initiating-coverage skill in Anthropic's anthropics/financial-services repository stores discounted cash flow (DCF) sensitivity data from Task 3 as a NumPy array of price per share. Rows are WACC values (weighted average cost of capital), and columns are terminal growth rates. The skill's sample numbers show the layout:

```python
wacc_values = [7.0, 8.0, 9.0, 10.0, 11.0, 12.0]
terminal_growth = [1.5, 2.0, 2.5, 3.0, 3.5]

dcf_sensitivity = np.array([
    [66, 71, 76, 82, 89],
    [58, 62, 67, 72, 78],
    [52, 55, 59, 63, 68],
    [47, 50, 53, 56, 60],
    [42, 45, 48, 51, 54],
    [39, 41, 44, 46, 49]
])
```

Six WACC values give six rows, and five growth rates give five columns. A WACC of 9.0 with terminal growth of 2.5 reads 59. The mandatory chart_28 shows DCF sensitivity as a 2-way heatmap.